A platform team maintains a shared agent library used across a retailer's engineering groups. Each group chooses its own working model, from Claude Haiku 4.5 up to Claude Fable 5.2, and the team wants a single default planning model that never causes a model mismatch.

The library uses the advisor tool, in beta on the Claude API, where an executor model consults an advisor model and the two must form a valid pair. Only Claude Mythos 5.2 (`claude-mythos-5-2`) and Claude Fable 5.2 (`claude-fable-5-2`) are accepted by every executor in the tool's compatibility list. A default of Claude Opus 5.6 would break for Fable and Mythos 5.1 and 5.2 executors, returning a `400 invalid_request_error`.

The shared Python definition can therefore be:

```python
tools = [
    {
        "type": "advisor_20260301",
        "name": "advisor",
        "model": "claude-fable-5-2",
    }
]
```